Destroying or replacing an Anthropic workspace through Terraform archives it, and the public beta Anthropic Terraform provider blocks both actions unless it is told otherwise. To allow them, turn the guard off and apply that change on its own first, then carry out the destroy or replacement. The guard is the `deletion_protection` argument on `anthropic_beta_workspace`. Its default is `true`, and the value that permits the destroy or replacement is `false`.